**When exactly does Claude's "turn" end if it keeps calling my tools? I figured each tool result I post starts a new one.**

It doesn't. In the Claude API, a user message that carries tool results continues the assistant turn already in progress. The turn closes only once Claude delivers its full response, so the entire tool loop is one assistant turn, whether it needs two requests or ten.

```text
User:      What's the weather in Paris?
Assistant: [thinking] [tool_use: get_weather]
User:      [tool_result: 20°C, sunny]
Assistant: [thinking] [text: It's 20°C and sunny in Paris.]
```

That exchange is two requests and one turn. Both responses show a `thinking` block, which holds Claude's reasoning, but either one could be absent. Claude decides separately on every request whether it needs to think.